**Q: Just confirming before I set up credentials: the Zoom MCP servers bundled with the Claude plugin expect user OAuth, yes?**

Yes. User OAuth is the primary documented authentication path for Zoom's Model Context Protocol (MCP) servers, and the plugin's zoom-mcp skill names it as the expected auth model for the Zoom MCP servers bundled in the Zoom plugin for Claude.

The plugin's README has you export bearer tokens for the Zoom surfaces you want Claude to use before using the bundled servers. For Zoom MCP and Whiteboard MCP, its placeholders are a user OAuth access token:

```bash
export ZOOM_MCP_ACCESS_TOKEN="your_zoom_user_oauth_access_token"
export ZOOM_WHITEBOARD_MCP_ACCESS_TOKEN="your_zoom_user_oauth_access_token"
```